An immunologist already has a cleaned, clustered dataset saved on disk. A colleague later sends a separate file with mature and newly transcribed RNA counts, and he needs the two in one object. The veloVI workflow in the scvi-tools skill of Anthropic's bio-research plugin, in the knowledge-work-plugins repository, covers both loading and merging. Here `scv` is scvelo and `sc` is scanpy.

Output from velocyto is a loom file read with scvelo, while kb-python output is read with scanpy:

```python
adata = scv.read("velocyto_output.loom")
# Or load from kb-python
adata = sc.read_h5ad("adata.h5ad")
```

The counts sit in `adata.layers["spliced"]` and `adata.layers["unspliced"]`. His case is the one where the loom file and the processed h5ad are separate, so he merges the velocity data into the processed object:

```python
ldata = scv.read("velocyto.loom")
adata = sc.read_h5ad("processed.h5ad")
adata = scv.utils.merge(adata, ldata)
```